`system`, `tools` and `messages` are the request parts to handle carefully when your own code calls Claude Fable 5.2 or Claude Mythos 5.2. The prefix check returns a 400 error if content before a thinking block has changed. Code stays unaffected if it holds `system` and `tools` constant for the entire conversation, only appends to `messages` without changing, reordering or removing earlier entries, and returns each assistant turn exactly as the API gave it, all blocks in their original order. Test any code that alters the system prompt, tools or history before moving from Claude Fable 5.1 or Claude Mythos 5.1.